**Q: What goes in `region` if I want the global endpoint from Python? A full example for Claude on Agent Platform would help.**

**A:** Pass the string `"global"`. This script calls Claude Opus 5.6 on Claude Models on Google Cloud (Google managed):

```python
from anthropic import AnthropicVertex

client = AnthropicVertex(project_id="MY_PROJECT_ID", region="global")

message = client.messages.create(
    model="claude-opus-5-6",
    max_tokens=1024,
    messages=[{"role": "user", "content": "Hey Claude!"}],
)
print(message)
```

Replace `MY_PROJECT_ID` with your Google Cloud project ID, and install the SDK with `pip install -U "anthropic[vertex]"`. The client authenticates with Application Default Credentials, which might require running `gcloud auth application-default login`. Since the model is Claude Opus 5.6, the project must have data sharing turned on or zero data retention approved for that model. If it has neither, the request returns a 403 error.